# Reply to a colleague: "the Claude Tag API says my channel doesn't exist"

Hi Priya,

You wrote that Set Up Slack Channel returns `404` with no error code, although you can see the channel in Slack. In the Claude Tag API that status has several causes, so please work through them in this order.

First, check Slack itself. The setup request confirms that the channel is in the workspace you named, that it isn't archived, that Claude's Slack app can see it, and that the workspace has the app installed. If our organization owns that workspace through an Enterprise Grid, the installation has to be on the Grid.

If all four conditions hold, list workspaces with no filter, using exactly the key and headers of the failing call:

```text
x-api-key: <Enterprise Admin API key>
anthropic-beta: experimental-claude-tag-2026-10-21
```

That call refers to no particular resource, which makes its status informative:

- **It returns `200`.** An ID in your setup request is wrong. Check the path, body and query for something that wasn't found or isn't our organization's. The ID of an Enterprise Grid workspace that isn't set up yet gives `404` too.
- **It returns `404`.** All endpoints do this for one of two reasons. Either the `anthropic-beta` header is missing, or the API isn't enabled for the organization that the key belongs to. The API is in beta and is available only to Claude Enterprise organizations, so confirm that you're working in one.
- **It returns something else.** Resolve that error before going back to the setup request.

You also asked whether you should replace the key. A missing `x-api-key` header, or a key that the API doesn't recognize, returns `401`, which isn't the status you reported.

Send me the status of the list call once you have it.

Marco